**Writing the recap by hand while a courier booking is open**

Registrars at a museum arrange artwork loans through an assistant that runs on Claude message threads with threshold compaction (Claude API, beta headers `message-threads-2026-08-12` and `compact-2026-01-12`). Whenever the `compaction` block comes back with `content: null`, meaning no summary was written at the token trigger, the app composes its own and starts a new thread from it.

That substitute is valid, with one exception. If an async tool call is still running (its latest `tool_result` has `status: "running"`), such as an unconfirmed courier booking, don't write your own summary. The thread started from it doesn't contain the call, so the courier's later confirmation has no call to answer.

Two options preserve the call: send the same request again, or send the full conversation without `thread`. When `stop_reason` is `"refusal"`, choose the second.